**New diagnostics tool in the single-agent-loop-kit support desk: what arguments, and what if the serial number is missing?**

The v1 change in the support-desk as-tool run added a router tool called `diagnose_device` in `app/orchestrator.py`. It takes two required parameters, `serial` and `question`. A call that arrives without a serial number is refused in code, so that check does not depend on the model following its prompt. The same change took `diagnostics` out of the `delegate` enum, the set of allowed values for `delegate`, so the router now reaches diagnostics through the tool.